**What's the worst case if I update an `anthropic_telemetry_destination` using an org-scoped service account key?**

You can lose exports later. On the Claude API, changes to OpenTelemetry destinations, workspace members or external keys through the Anthropic Terraform provider call for a credential with the `org:admin` scope. A personal or service account key scoped to the organization is the wrong choice for them.

Suppose your apply replaces the destination's credentials and the API refuses the key. The destination goes on using its old credentials. As soon as your observability platform revokes those, the destination's exports stop.

Give the provider block an `org:admin` credential before you apply, either a federation profile whose rule has that scope or a login made with `--scope org:admin`.